**Decision guide: do the data handling terms of Claude Managed Agents fit a project?**

Claude Managed Agents (beta) runs Claude in sessions that are started from an agent, a reusable and versioned configuration of model, system prompt, tools, MCP servers and skills. Its data handling terms can be checked with four questions.

**Is zero data retention (ZDR) a condition of the project?** Managed Agents is not ZDR-eligible in the general case. A single exception exists, and it has two parts: the Managed Agents setup is self-hosted, and it falls under Legacy ZDR. Outside that combination, treat the feature as ineligible.

**Is HIPAA eligibility a condition?** Managed Agents has none. The exclusion extends to every Managed Agents sub-feature, so using a narrower slice of the product does not change the answer. The self-hosted Legacy ZDR exception concerns ZDR only.

**How long do session transcripts last?** A session is a stateful resource, and its transcript stays until you delete it. A project that wants old transcripts gone has to delete them itself.

**Which API calls do these terms cover?** They apply to three endpoints: `/v1/agents`, `/v1/sessions` and `/v1/environments`.

| Question | Answer for Managed Agents |
| --- | --- |
| ZDR | Not eligible, apart from self-hosted Managed Agents under Legacy ZDR |
| HIPAA | Not eligible, for all sub-features |
| Transcripts | Kept until deleted by you |
| Endpoints covered | `/v1/agents`, `/v1/sessions`, `/v1/environments` |

A project with neither ZDR nor HIPAA among its conditions can set the first two rows aside, and transcript deletion remains the item to plan for.